**Q: Does the clinical-trial-protocol skill only put contraception rules on female participants? That's what I expected.**

No, it covers males as well. Anthropic's clinical-trial-protocol skill in the anthropics/healthcare repository calls for two separate contraception inclusion criteria. The first is for women of childbearing potential (WOCBP): it defines WOCBP, requires an effective contraception method with the acceptable methods named, and sets the duration, during the study and for a stated number of months after. The second requires males whose partner is a WOCBP to use effective contraception for a specified duration.

Pregnancy testing is a further, separate criterion. WOCBP must have a negative pregnancy test within a set number of hours before the first dose, and the protocol specifies whether the test is serum or urine. The skill's instructions give the month and hour counts as "X" placeholders.